**Where Claude Desktop shows that HIPAA is in effect**

To see on a member's computer that the HIPAA configuration (unified or earlier) has reached Claude Desktop, quit the app, reopen it, and open the account menu. A second place to look is the title bar, but only for members without unified Claude, and Mac users have to open the sidebar before anything appears there. In both places the text to find is **HIPAA configured**. Seeing it doesn't tell an administrator which of the two configurations the organization has.